**Test connection** in Claude Desktop lets an administrator verify a non-empty `sshHostAllowlist`, the Claude Code managed settings key that limits Desktop's SSH sessions to approved hosts. On a computer that received the key, where the user signs in with a Claude account, add an SSH connection whose hostname isn't on the list, such as `other.example.com`, and select **Test connection**. An allowlist that applied produces this message:

```text
Connection failed: Blocked by policy
```